**Q: How did Anthropic decide when a business area was ready to start using its Claude analytics agent?**

Launches are gated per domain. As Anthropic's data team describes it in its June 3, 2026 article, a domain owner can't announce the agent to their stakeholders until their slice of the offline eval set (question/answer pairs for that domain) clears a threshold. The team initially set that threshold at ~90%. The gate forces fixes to the reference docs, which describe a domain's tables and gotchas for the agent, before users see the failures.